`temperature`, `top_p`, and `top_k` must be removed from Messages API requests when migrating from Claude Opus 4.6 or earlier to Claude Fable 5.2. Manual extended thinking goes too. It is this configuration, and it returns a 400 error on `claude-fable-5-2`:

```text
thinking: {type: "enabled", budget_tokens: N}
```

In its place, choose an effort level, which controls how deeply Claude Fable 5.2 thinks.